A weather-alert service asks Claude to rewrite forecasts in plain language, does some unrelated setup, and only then attaches the step that formats the reply. Usually that step runs in the background. Occasionally it runs on the main thread and holds up the next task.

Timing explains the difference. Every Anthropic Java SDK client has a completion executor, a set of threads that starts async requests and processes their responses. Callbacks chained with methods such as `thenApply` run on that executor if they were attached before the call completed. Once the future is complete, a newly added callback runs on whichever thread adds it.

Chaining directly onto the call, ahead of the setup work, avoids the long gap in which the reply can arrive first:

```java
client.async().messages().create(params)
    .thenApply(message -> message.content());
```

Here `client` is an `AnthropicClient`, and `params` is the request's `MessageCreateParams`.